An architect's planning job in Claude Code has one agent that stays silent for long stretches and keeps getting restarted. The other agents are fine.

The job is a dynamic workflow, a JavaScript script that starts subagents with `agent()` calls. Claude Code ends an attempt when no output arrives within the stall window, and there are two ways to lengthen it. For a single agent, pass `stallMs` in milliseconds on its call. This one allows 30 minutes:

```js
agent(prompt, { stallMs: 1800000 })
```

For every agent, set `CLAUDE_ASYNC_AGENT_STALL_TIMEOUT_MS`, keeping in mind that it also affects subagents outside workflows. Since only one agent is slow, she chooses `stallMs`. A longer window does nothing for the error `agent lost its reply on all 6 attempts`, where a streaming idle watchdog ended the response first.